**Blocking Remote Control for every session on a computer**

One key keeps both Claude Desktop sessions and terminal CLI sessions of Claude Code from connecting to your other devices through Remote Control. It goes in `~/.claude/settings.json` on that computer:

```json
{
  "disableRemoteControl": true
}
```

Saving the file doesn't necessarily cut existing connections. If a session was connected at that moment, it can remain so, and you have to turn Remote Control off for it yourself, for example with its **Remote Control** switch in Desktop. Sessions that aren't yet connected are stopped from connecting by `disableRemoteControl`.